**Q: `axScreenReader` in `.claude/settings.local.json` does nothing. Bug?**

No, that is how Claude Code scopes the key. `axScreenReader`, which turns on screen-reader mode (flat text without decorative borders or animations), takes effect from your user settings in `~/.claude/settings.json`, from managed settings deployed by your organization, or from a file that you pass with `--settings`.

Project and local settings are ignored for this key. A repository's `.claude/settings.json` can't switch screen-reader mode on or off, and neither can your personal `.claude/settings.local.json`. Move the line to your user settings file and it will apply:

```json
{
  "axScreenReader": true
}
```